A travel-booking agent was moved to a smaller Claude model, and the dashboards looked good at first: responses began sooner and text streamed faster. Yet the time from a customer's request to a confirmed itinerary barely changed.

Both observations can be true. A smaller Claude model usually has a shorter time to first token (TTFT), the wait before the first token arrives, and a higher output speed. A faster model isn't automatically a faster task, though. One that writes several times as many tokens, or takes more calls to finish, can give the speed back.

The developer should look past per-call speed on the Claude API and count what each booking consumes: output tokens and number of calls. The comparison that settles the choice is seconds per completed task, measured on an eval of representative bookings, with output tokens per task shown next to it.